**Q: Say someone walks away from our TV app halfway through signing in to Zoom and comes back half an hour later. I'm guessing the code on screen is dead by then?**

It is. A Zoom device code expires in 15 minutes, so the user has to complete authorization quickly. After expiry, polling the token endpoint returns `expired_token`, and the Device Authorization Flow must be restarted, beginning with a new device code request. The Zoom plugin's example stops polling at that point and rejects its promise:

```javascript
if (errorCode === 'expired_token') {
  // Device code expired (15 minutes), restart flow
  reject(new Error('Device code expired. Please restart authorization.'));
}
```

Here `errorCode` is the error value read from Zoom's failed token response.